**Q: Which lab techniques have native parsers in instrument-data-to-allotrope?**

Nine categories appear in the supported-instruments reference of this skill, which belongs to the Bio-Research plugin in Anthropic's knowledge-work-plugins repository. They are cell counting, UV-Vis spectrophotometry, plate readers, ELISA/immunoassay, qPCR/PCR, chromatography (HPLC, LC), electrophoresis, flow cytometry and solution analysis. The native parsers come from the allotropy Python library. Every instrument in a category is listed with two details: its value in allotropy's `Vendor` enum, which identifies the instrument in code, and its file types. Under cell counting, for example, the Beckman Coulter Vi-CELL BLU is listed with `BECKMAN_VI_CELL_BLU` and .csv files.